**Q: If my MCP event subscription ends up on polling, I have to write my own timer loop around `events/poll`, right?**

No. Under the non-normative SDK guidance in SEP-3415 (MCP Events extension, created 2026-10-05), the client SDK owns that loop, and the caller neither implements nor manages it. For each subscription the SDK runs a background loop that calls `events/poll` at the interval the server recommends. That interval is clamped to a configurable floor, 1000 ms by default. Events are yielded to the subscription's async iterator, so in the proposal's illustrative Python SDK your code only consumes them:

```python
sub = await client.subscribe("email.received", arguments={...}, delivery="poll")

async for event in sub:
    details = await client.call_tool("get_email", {"id": event.data["messageId"]})
```